Dmitri leads a backend team with firm style rules, and he wants Claude Code to follow them whenever it writes or reviews code, without anyone typing a command first. The claude-code-setup plugin's skills reference shows a Claude-only skill for this, `project-conventions`. Its frontmatter sets `user-invocable: false`, so users cannot invoke it and it serves as background knowledge that Claude applies automatically:

```yaml
---
name: project-conventions
description: Code style and patterns for this project. Apply when writing or reviewing code.
user-invocable: false
---
```

The sample content has three headings. Naming Conventions lists PascalCase for React components, camelCase for utilities, UPPER_SNAKE_CASE for constants and kebab-case for files. Patterns includes using `Result<T, E>` for fallible operations, preferring composition over inheritance, and the `{ data, error, meta }` shape for all API responses. Forbidden lists `any` types, `console.log` in production code and synchronous file I/O.